Getting an agent's final output in Python takes an `isinstance` test and an error check on each message of the session. Once a message is the result and carries no error, its `result` attribute holds the text to print.

```python
import asyncio
from claude_agent_sdk import ClaudeAgentOptions, ResultMessage, query

async def main():
    options = ClaudeAgentOptions(model="claude-sonnet-5", allowed_tools=["Read", "Glob", "Grep"], max_turns=8, cwd="/path/to/repo")
    async for message in query(prompt="Summarize the open TODOs in this repo", options=options):
        if isinstance(message, ResultMessage) and not message.is_error:
            print(message.result)

asyncio.run(main())
```

Because the loop uses `async for`, it sits in an async function. The class being tested for is `ResultMessage` from the Claude Agent SDK.